**Does a blank Usage page mean my test request to Claude Platform on AWS went unrecorded? I checked seconds after sending it.**

A blank page at that point is expected. Usage data can take a few minutes to appear in the Claude Console, so the Usage page may show no data right after your first API call on Claude Platform on AWS. Looking a few seconds after the request is too early to draw any conclusion from it. Wait a few minutes, then open the Usage page in the Claude Console again before you start changing credentials or workspace settings.